**Do I still need the `files-api-2025-04-14` beta header to upload files to Claude from PHP?**

No. The Claude Files API, which stores an uploaded file so that messages can refer to it by ID, is out of beta. In the Anthropic PHP SDK you call it through `$client->files` and send no beta header. This works with SDK version 0.43.0 or later.

```php
use Anthropic\Core\FileParam;

$file = $client->files->upload(
    file: FileParam::fromResource(fopen('upload_me.txt', 'r'), contentType: 'text/plain'),
);
```

Tutorials and existing code that attach `files-api-2025-04-14` date from the beta period. New PHP code can leave that header out, and older code can be moved off it.